**Q: I thought any Claude Code plugin could be disabled whenever I liked, but `claude plugin disable` just rejected one. Is that a bug?**

That is expected behavior when the plugin is still required, and there are two ways it can be.

First, another enabled plugin may depend on it. The command fails and names those dependents, which you need to disable before disabling the plugin they rely on.

Second, your organization may require it as a synced plugin, meaning one synced from claude.ai. Here the command fails and saves nothing. The bulk form, `claude plugin disable --all`, respects organization requirements too: it skips plugins your organization requires and their dependencies.